Elena, a research software engineer, noticed that the helpers her agent delegates to were creating helpers of their own. She wants a flat structure: one main agent and one layer of workers.

In the Claude Agent SDK, these helpers are subagents, and the environment variable `CLAUDE_CODE_MAX_SUBAGENT_SPAWN_DEPTH` limits how deeply they nest. The default is `3` layers of subagents below the main agent. Claude Code stops a subagent at the bottom layer from using the Agent tool to spawn others. Elena sets the value to `"1"` through the `env` option, which stops subagents from using the Agent tool to spawn more:

```python
options=ClaudeAgentOptions(
    allowed_tools=["Read", "Grep", "Glob", "Agent"],
    env={"CLAUDE_CODE_MAX_SUBAGENT_SPAWN_DEPTH": "1"},
)
```

This applies to Python SDK v0.2.127 and TypeScript SDK v0.3.219 and later. On earlier releases, some subagent limits are missing or default differently.